**Pairing conversation: adding an approval prompt to a Java command-line tool built on Claude Managed Agents**

"The session went idle, so can I close the stream and ask the user?" the newer developer asked.

Her colleague said no. An idle event in Claude Managed Agents can carry the stop reason `requires_action`, which means that the session is waiting on the client. With the Anthropic Java SDK, the loop should leave only on other stop reasons: `if (!event.asSessionStatusIdle().stopReason().isRequiresAction()) break;`.

"Then who decides whether a paused tool call goes ahead?"

"Our code does," he said. "We write something like `approve(event)`. It can prompt a person or apply a rule that we choose. If the tool ever runs unattended, it should deny."

He showed how the answer goes back as an event. Here `call` is the paused tool-use event, and its `id()` becomes the `toolUseId`:

```java
client.beta().sessions().events().send(session.id(), EventSendParams.builder()
    .addEvent(BetaManagedAgentsUserToolConfirmationEventParams.builder()
        .toolUseId(call.id())
        .result(approve(event)
            ? BetaManagedAgentsUserToolConfirmationEventParams.Result.ALLOW
            : BetaManagedAgentsUserToolConfirmationEventParams.Result.DENY)
        .build())
    .build());
```

She noticed that the same `events().send` method carries user messages, and he confirmed that only the event passed to `addEvent` differs.

Her last question concerned failures: "Should `event.isSessionError()` end the program?"

"Print a line and go on reading," he answered. "Work can stay open after a session error, so an error event isn't a reason to leave the loop."